`@path` is a piece of syntax in the Anthropic CLI (`ant`) that inlines the contents of a file. It works in two places: inside a request body supplied on stdin, and inside structured flag values. It complements the way `ant` builds Claude API request bodies in general, which is from typed flags or from YAML read on stdin. With `curl`, by contrast, the JSON body is written by hand.